While reading the XML of a marked-up Word report, an IT analyst notices identifiers attached to pieces of text and asks which ones Claude keeps and which it adds. The docx skill, an example in Anthropic's November 19, 2025 article on how to create Skills, handles the two cases separately. A run is a `<w:r>` element, and its RSID is the value in the `w:rsidR` attribute:

```python
'<w:r w:rsidR="00AB12CD"><w:t>The term is </w:t></w:r>'
```

For unchanged text, the skill tells Claude to preserve the original run's RSID by extracting the `<w:r>` element from the original document and reusing it. For the new tracked changes, the unpack script suggests an RSID, which Claude notes and copies for use in its editing scripts:

```bash
python ooxml/scripts/unpack.py <file.docx> <dir>
```